Two pieces of information are usually packed into the string that enables an experimental Claude API feature: which feature it is, and when its beta came out. The feature comes first and the release date follows as year, month and day, all joined by hyphens. The MCP tunnels beta, required on `/v1/tunnels`, is `mcp-tunnels-2026-06-22`, and the Claude Managed Agents beta is `managed-agents-2026-04-01`. Most names fit this layout, though it is not a rule for all of them, and it is written `feature-name-YYYY-MM-DD`.